Model size and the effort setting are treated as the same tradeoff in Anthropic's commerce agents guide: intelligence against latency and cost. The guide says both should be chosen by measurement. A team first picks the quality metrics its business runs on (task completion, answer relevance, grounded accuracy), the eval score it won't go below, and its p50 and p99 latency and cost budgets. It then runs its entire eval suite across every model and effort level under consideration, weighing the results by the real query mix if production traffic exists.